The Claude Platform's prompt caching feature, which lets repeated prompt prefixes be billed at a reduced read price, comes with two cache durations: a default of 5 minutes and an optional 1 hour. They differ in write cost. Writing to the 5-minute cache is billed at 1.25x the input price, while writing to the 1-hour cache is billed at 2x. On either duration, a cache miss means the entire prefix is charged at that duration's write price rather than the read price.